A full tile of the Access Transparency transparency log (beta) is immutable, and this holds for hash tiles, which contain SHA-256 hashes, as well as entry bundles, which contain leaf entries. The Compliance API sends either one with this header:

```
Cache-Control: private, max-age=604800, immutable
```

Partial tiles, whose addresses end in `.p/{width}`, do not get this header.